Skills, connectors, and commands can be added to Claude together, in a single bundle, and that bundle is called a plugin. Claude Science offers its plugins in sets. An individual subscriber on Pro, Max, or Ultra picks the sets they want. For a member of a Team or Enterprise organization the route is different, because turning on Claude Science there is done by an Owner.